**Bedrock clients and the API key header**

*New to this codebase. We use the Anthropic Bedrock client with an API key. Will upgrading change the header it sends?*

No. The Anthropic SDK releases for Claude API version `2026-10-21` move the standard clients from `X-Api-Key` to `Authorization: Bearer <key>`, but the following Bedrock clients were sending their API key as a bearer token before those releases:

- Python: `AnthropicBedrockMantle`
- TypeScript: `@anthropic-ai/bedrock-sdk`
- C#: `MantleAwsClientOptions`
- Go: `bedrock.MantleClientConfig`
- Java: `BedrockBackend` and `BedrockMantleBackend`
- PHP: `Anthropic\Bedrock\MantleClient`
- Ruby: `Anthropic::BedrockMantleClient`

If yours is on that list, this particular header change leaves it as it was.